**`Ctrl+Z` in an attached session**

`Ctrl+Z` detaches from a Claude Code background session and sends you back to where you started. If you attached from agent view, the research-preview session list opened with `claude agents`, you return to agent view. If you ran `claude attach` from your shell, you return to the shell. It is also the key to use when a dialog has focus and isn't responding to `←`. The session keeps running after you leave.